The algorithmic-art skill, in Anthropic's GitHub repository anthropics/skills, has Claude produce generative p5.js art as a single HTML artifact that works immediately. It can be used in three ways. In claude.ai it is displayed as an interactive artifact and runs instantly. Saved as a file, it opens in any browser with no server needed. To share it, a user sends the HTML file, which the skill describes as "completely self-contained."